**getCommandClient() in the Zoom Video SDK for Web**

`getCommandClient()` gives a web app access to the command channel, the Zoom Video SDK feature for custom signaling between participants. The Zoom plugin's video-sdk/web skill sets a strict order for it. The method must be called after `client.join()`, and listeners must be registered after join, not before. The skill also flags the name: the Web SDK uses `getCommandClient()`, not `getCmdChannel()`. Its guide is `examples/command-channel.md`.